**A countdown appears a few days before a release**

Mireille, a mobile developer on a Claude Max subscription, opens Claude Code on Monday and sees `login expires in 3 days`. Her release ships on Friday, and she wonders whether something is broken.

Nothing is broken. A stored claude.ai login in Claude Code has two end dates, an earlier one and a later one, and Claude Code starts showing this warning on the earlier date. She renews the login by typing this at the Claude Code prompt:

```text
/login
```

Using Claude Code doesn't extend the login, so the renewal has to be a fresh sign-in. The warning appears only when a claude.ai login is the active credential. Her colleague, who authenticates with an `ANTHROPIC_API_KEY` from the Claude Console, doesn't see it. In Claude Code v2.1.318 or later, running `claude auth status --text` in the shell shows both dates when they are known.